**Q: Embeddings are really only good for search in RAG systems, right?**

Search is one use, but there are others. The embeddings guide in Anthropic's Claude Cookbooks says that two operations, comparing the similarity of strings and clustering strings by their distance from one another, allow for "a wide variety of applications." It names three of them: search, which it notes is popular in RAG architectures, recommendations, and anomaly detection. All three rest on the same property of text embeddings, which are vectors of floating point numbers that represent text: the distance between two vectors measures how related the underlying texts are, and a smaller distance predicts higher relatedness.